# Worked example: building `ant` with Go, then listing Agent Skills from Python

Tomás keeps a Go toolchain on his Linux laptop and prefers to build tools from source. His goal is to see which Anthropic-managed Agent Skills the Claude API offers. Agent Skills give Claude specialized expertise for tasks such as creating documents.

**Installing the CLI.** Building `ant`, the Claude Platform command-line tool, with `go install` needs Go 1.26.11 or later, so he confirms his version first. Go writes the binary to `$(go env GOPATH)/bin`. That directory is missing from his `PATH`, so he adds it.

```bash
go install github.com/anthropics/anthropic-cli/v2/cmd/ant@latest
export PATH="$PATH:$(go env GOPATH)/bin"
```

**Signing in.** He runs:

```bash
ant auth login
```

A browser window opens. This is his first sign-in and he belongs to two organizations, so he picks one of them and then chooses a workspace. A member of a single organization would choose only the workspace.

**Calling the Skills API.** His script contains no credentials. The SDK and the CLI pick up his sign-in automatically, provided `ANTHROPIC_API_KEY` is not set, and his shell doesn't set it. With the imports and the Python SDK `client` set up at the top of the script, he adds:

```python
skills = client.skills.list(source="anthropic")

for skill in skills.data:
    print(f"{skill.id}: {skill.display_name}")
```

**Reading the result.** The loop prints one line each for `pptx`, `xlsx`, `docx` and `pdf`. What the call returns is metadata, meaning each Skill's name and description. Claude loads that same metadata at startup to work out which Skills exist. This is level one of progressive disclosure: Claude discovers the Skills while their full instructions remain unloaded.